Whoever migrates someone else's Bedrock code to the `anthropic` Python SDK 1.x may not know which AWS region it should use. The right move is to list the call site and ask, never to make a region up. Writing `"us-east-1"` is justified only after the owner confirms that the 0.x implicit default was what the application used. The real region then goes into `AWS_REGION` or `aws_region=`.

```python
# Only if the old implicit default was really in use
client = AnthropicBedrock(aws_region="us-east-1")
```